**HTML presentations, ASCII diagrams and spaced repetition in Claude Code**

Three techniques from the Claude Code team put Claude Code to use for learning. Visual HTML presentations, generated by Claude, explain unfamiliar code. ASCII diagrams, which you get by asking for them, lay out new protocols and codebases. A spaced-repetition skill is something you build yourself: you explain your understanding of a topic, and Claude asks follow-up questions to fill the gaps.